A project that runs static type checks on its Claude API code may see those checks start failing after only a minor version bump of the client, while the program itself behaves the same at runtime. That outcome is permitted. The Anthropic Python SDK (`anthropic`) generally follows SemVer, but its versioning policy lets backward-incompatible changes that affect only static types, without breaking runtime behavior, ship as minor versions.